After a smooth trial on his laptop, a startup's operations lead asks whether the same helper container can be copied to the servers that will run agents for real customers.

Anthropic's openshell-policy quickstart says no: its ops container is for a laptop, not for production. The ops container is the one that holds the NVIDIA OpenShell CLI, the prover, `ant` and agentpolicy when the OpenShell gateway runs in Docker, and commands reach it through `scripts/ops`.

The container runs as root, and the setting below refuses that:

```yaml
protect_signers: true
```

With that setting on, running as root in the ops container is rejected. The container exists for machines where OpenShell's host binaries cannot run, such as macOS with endpoint protection. He can keep using it for local trials and should leave it out of the production deployment.